# Onboarding briefing for engineers new to the Anthropic Terraform provider

**Know where your runs land.** On the Claude API, a login acts in the workspace you chose when you signed in, provided its scope isn't only `org:admin`. Without a choice at sign-in, you are working in the organization's default workspace. A workspace-scoped Developer API key is simpler, because it acts in the one workspace it is scoped to.

**Know what the organization resources reach.** They are built on the Admin API and manage four areas: workspaces with their members, service accounts with federation rules, encryption keys, and OpenTelemetry destinations. For Developer API keys, invites, usage reports, and the remainder of the Admin API, call that API directly.

**Add the right people to workspaces.** When someone asks for access, look at their organization role first. A user or developer is a fit for `anthropic_workspace_member`. An organization admin or a billing member is not: both already have a role in every workspace, and the API refuses to add or remove them.

**Treat Claude Tag separately.** The beta `anthropic_beta_claude_tag_*` resources manage Claude Tag in Slack for a Claude Enterprise organization. Their credential is an Enterprise Admin API key rather than the credentials the other resources accept. Place them in their own configuration or provider block, with the pin set to the Claude Enterprise organization. Where other provider blocks share that configuration, each needs `profile` set, as here:

```hcl
provider "anthropic" {
  organization_id = "00000000-0000-0000-0000-000000000000"
  profile         = "workspace-admin"
}
```

A block without `profile` can pick up the Enterprise Admin API key from `ANTHROPIC_API_KEY`.